# True or false: five claims about Claude API stops and refusal fallbacks

Server-side refusal fallbacks are a beta Claude API feature: when `claude-fable-5-2` (Claude Fable 5.2) declines a request on policy grounds, the `fallbacks` parameter lets the API re-run it on another model in the same call. Each response also has a `stop_reason` field that says why generation ended.

**"`pause_turn` means the model has given up."** False. The value shows up in agentic flows and reports a pause from which the model can be resumed.

**"With a fallback configured, `stop_reason` is never `"refusal"`."** False. The fallback model is able to refuse too. A final `"refusal"` means that every model in the chain declined, so `response.model` should be reported as the serving model only if a fallback ran and `response.stop_reason !== "refusal"`.

**"One beta value covers both shapes of `fallbacks`."** True. `server-side-fallback-2026-07-01` serves the array form and the scalar `fallbacks: "default"` alike. The older `server-side-fallback-2026-06-01` is accepted for the array form only, and every other `server-side-fallback-*` value gets a 400.

**"A declined attempt costs nothing if another model finishes the job."** False for a decline that comes mid-stream, which is billed at normal rates. The rescue itself is charged at the rates of the fallback model, and cache repricing is applied automatically. A decline before any output is a separate billing case.

**"The parameter works wherever Claude is hosted."** False. Amazon Bedrock, Vertex AI and Microsoft Foundry do not offer it, and Anthropic's docs don't list it for Claude Platform on AWS. On those platforms a TypeScript SDK application registers the client-side `betaRefusalFallbackMiddleware` on its client.